Carlos leaves Claude Code working on long refactors while he edits video in another window. He wants to decide whether the desktop pop-ups include a glimpse of the conversation, because a glimpse tells him if it's worth switching back. He searched his `settings.json` files for a place to change this.

The Claude Code key he needs is `showNotificationPreviews`, which chooses whether desktop notifications preview the conversation. It is one of a short group of global config keys, and Claude Code keeps those in `~/.claude.json` instead of in a settings file.

Carlos should therefore edit `~/.claude.json`. The names are easy to confuse: `~/.claude/settings.json` is the user settings file, and it isn't where this key goes. The same holds for the project file `.claude/settings.json` and the local file `.claude/settings.local.json`.